**Claude Opus 5.6 reports its own progress**

Claude Opus 5.6 writes updates on its own while working through long agentic tasks. That affects Messages API code carried over from Claude Opus 4.6, 4.5 or 4.1 that forces status messages at fixed intervals, after every three tool calls for example. For such code, the migration step is to drop the forced schedule and prompt the model for progress updates instead. Requests succeed either way, so no error points to this change.